**What is this "Claude in Production: Executive Briefings" thing? Is it a developer course?**

It is not pitched at developers. "Claude in Production: Executive Briefings" is a webinar series from Anthropic, made up of live briefings for technology and security leaders. Its subject is what it takes to run Claude safely at enterprise scale. Anthropic aims the series at executives and at the leaders who work alongside them. Developers looking for technical material have other Anthropic webinar series to choose from, such as "Build faster with Claude on Google Cloud," which Anthropic and Google Cloud built for developers.